The message "could not lock config file" from `git config` can appear on a Linux host while a sandboxed command runs. One cause is an empty, read-only placeholder at `.git/config.lock`, created because bubblewrap needs something to mount over in order to deny writes to a path that does not exist yet. Missing intermediate components get empty directories. Such placeholders remain visible on the host while a sandbox lives and are then removed. They come from `denyWrite` entries under writable directories in Anthropic Sandbox Runtime (srt).